**Interface hints that break a stage-lighting assistant**

A theatre's lighting console has a TypeScript assistant whose tool inputs are Zod schemas. To draw sliders in the right sequence, the developer attached a custom `x-order` value through Zod's `.meta()`. With `strict: true` set on the tools, requests to Claude Sonnet 5.6 come back as 400 errors.

On Claude Opus 5.6 and Claude Sonnet 5.6, a structured-outputs schema, whether for a strict tool or for JSON outputs, returns a 400 if it contains a keyword that isn't part of JSON Schema. `x-order` is such a keyword. The SDKs leave these keywords in strict tools and raw schemas, so the developer has to remove them, for example by storing slider order outside the schema.

The same stray keywords can arrive through Pydantic's `json_schema_extra` in Python or through an MCP server's schema, so the final schema is worth inspecting before it is sent.